`allowed-tools` is a field in the YAML frontmatter at the top of a skill's `SKILL.md` file. For a synced skill, meaning one that Claude Code downloads from your claude.ai account, the field applies in three kinds of session on your machine: terminal, VS Code, and Agent SDK. There is one exception. If your organization turns on the `allowManagedPermissionRulesOnly` setting, the synced skill's `allowed-tools` field doesn't apply.